A backend engineer at an online music school gets a message from the mobile team: what does the server need to provide so students can enter a live lesson from their iPhones, and where should the keys live?

For a Zoom Video SDK iOS integration, the Zoom plugin's Video SDK iOS 5-Minute Preflight Runbook (in Anthropic's knowledge-work-plugins repository) lists three required items:

- The Video SDK app credentials, the SDK Key and Secret, are stored server-side.
- The session JWT token is generated by the backend.
- The session fields `sessionName`, `userName` and role type are resolved before join.

The engineer therefore keeps the Key and Secret on the server and issues the session token from there. These items matter when troubleshooting as well, since the runbook ties an immediate join failure to an invalid or expired token or a session field mismatch.